**Q: I already have an example meal plan in my Claude prompt, wrapped in tags. Can I get more out of it without adding a second one?**

Yes. Add a brief explanation of why the example is good, and place it after the closing `</ideal_output>` tag:

```
<ideal_output>
[Your example output here]
</ideal_output>

This example meal plan is well-structured, provides detailed information on food choices and quantities, and aligns with the athlete's goals and restrictions.
```

A short note like this makes the example more effective. The sample output shows Claude what to produce, and the explanation helps Claude understand why that output is considered ideal. Here the sentence names the qualities that matter: structure, detail on foods and quantities, and fit with the athlete's goals and restrictions.